**Connecting users to a managed MCP server without a click**

Normally a Claude Desktop user clicks **Add** or **Connect** and signs in to a managed MCP server through the browser. An administrator who wants users connected with no click can arrange it for a **Bring your own client** server. Pick one of two switches, **Auto-connect** (`oauth.autoConnect`) or **Auto-connect with your identity provider** (`oauth.enterpriseManaged`), and complete the fields that the chosen switch depends on. Versions of Claude Desktop before 20.10192.0 ignore both keys, so their users still sign in with a click.